**Getting the request ahead of a cloud platform's rewrite**

A Claude SDK client for a cloud platform rewrites outgoing requests, and the component that retries refusals should see a request before that rewrite happens. Registering it on the client achieves this. Order also decides what touches the retries: a logging middleware added earlier is bypassed, whereas one added later handles each retry. The component in question is the beta client-side refusal fallback middleware.